A developer whose users write in German, Hindi or Korean might look for a special Claude model that handles non-English text. No such selection step is needed, because all Claude models come with multilingual support, the capability to process and generate text in most world languages that use standard Unicode characters. An application already running on `claude-opus-4-8` or `claude-haiku-4-5-20251001` has the capability just as one on `claude-opus-5-6` does.